**Finding Claude Science after the desktop app closed**

A marine ecologist returns from a long field season and goes looking for the separate science program she used to analyze her survey counts. She wants to know where it went and whether her earlier work can come with her.

The standalone Claude Science desktop app has closed. Claude Science has moved into Claude itself, where it is now something to turn on. It adds plugins and interactive viewers to Claude, so her analysis now happens in a Claude chat.

Because she used the app before, she can add her work to Claude at claude.ai/move-claude-science, and a migration FAQ is available for former users. How Claude Science gets turned on depends on her plan. On Pro, Max, or Ultra she chooses which sets of Claude Science plugins to add, and on Team or Enterprise an Owner turns it on.